Responses from server-side fallback, a Claude API beta that moves a classifier-refused request to another model, are specified for both delivery modes: streaming and non-streaming. Anthropic describes what a response contains after a fallback in each mode and what the application should send back on the following turn. For message threads, `fallbacks` belongs on every request of the thread or on none, and a turn written by a fallback model is not stored.